Most people carry an instinct over from chatting: wait until the response is done, then regenerate it. That habit is worth resisting when Claude is working on a delegated task. A user who follows the plan and progress and spots Claude using the wrong source, format or tone should jump in right then. Redirecting is cheap in Claude Cowork, which is designed to take course corrections while a task is running.